**How to summarize a month of Zoom usage**

These steps follow the usage-reporting guide in the partner-built Zoom plugin, published in Anthropic's knowledge-work-plugins GitHub repository.

**Step 1: Confirm access.** The guide requires an admin or owner account and the `report:read` scope. Its requests send the token in a header of the form `Authorization: Bearer {accessToken}`.

**Step 2: Fetch the daily report.** Send `GET https://api.zoom.us/v2/report/daily` with a `year` and a `month`. The guide says the response carries `dates[]`, `total_meeting_minutes`, `total_meetings` and `total_participants`.

```javascript
const axios = require('axios');

async function getDailyUsage(year, month) {
  const response = await axios.get(
    `https://api.zoom.us/v2/report/daily`,
    {
      params: { year, month },
      headers: { 'Authorization': `Bearer ${accessToken}` }
    }
  );
  return response.data;
}
```

**Step 3: Roll the days up.** The guide's `getMonthlyStats` function adds up `meetings`, `meeting_minutes` and `participants` across the entries in `dates` to produce three monthly totals. It divides `total_meeting_minutes` by `total_meetings` for the average meeting duration and returns 0 when `dates` is empty. The entry with the highest `meetings` value becomes the peak day.

**Step 4: Look at one user.** A separate endpoint lists a single user's meetings over a date range. The example passes `from`, `to` and `page_size: 300`, then reads the `meetings` array:

```javascript
async function getUserActivity(userId, fromDate, toDate) {
  const response = await axios.get(
    `https://api.zoom.us/v2/report/users/${userId}/meetings`,
    {
      params: { from: fromDate, to: toDate, page_size: 300 },
      headers: { 'Authorization': `Bearer ${accessToken}` }
    }
  );
  return response.data.meetings;
}
```